Callbacks in the Zoom Video SDK for Linux, such as `onRawDataFrameReceived` for raw video frames, run on the SDK's internal threads. The thread safety guidance in the Zoom plugin's video-sdk/linux skill (anthropics/knowledge-work-plugins repository) pairs that fact with three rules. Do not perform heavy operations in a callback, use message queues for asynchronous processing, and do not call `cleanup()` from inside a callback.